The makers of a podcast-editing tool manage everything in the Claude Console. Their backend developer wants a weekly digest of organization events and wonders how far a credential created there will reach.

The credential is a Console Admin API key, recognizable by the prefix `sk-ant-admin01-...`. An organization admin creates it on the Admin keys page in the Claude Console (`platform.claude.com/keys/admin-keys`). It works with the Admin API. Within the Compliance API it reaches two things: the Activity Feed, which supplies the events for the digest, and Safety Cases. Chats, files, projects and sessions are the territory of a different key type, the Compliance Access Key.

Timing matters for one use. To work with Safety Cases, the Console Admin API key must be created while the Safety Cases API is available.